**I administer a Claude apps gateway. Can I remove the attribution block from Claude Code sessions, including the ones in Claude Desktop's Code tab?**

You can, with one environment variable:

```
CLAUDE_CODE_ATTRIBUTION_HEADER=0
```

Claude Code 2.1.299 (October 14, 2026) added a field to the attribution block in Claude Code sessions behind a Claude apps gateway. Setting `CLAUDE_CODE_ATTRIBUTION_HEADER=0` removes the block itself, not just that new field.

The same release added support for turning the block off in Claude Desktop's Code tab. For that surface, set `CLAUDE_CODE_ATTRIBUTION_HEADER=0` in the `env` of the Claude apps gateway's `code` policy.